"Open assumptions" is a part of the owner's review in the output template of the proposal-builder skill, from Anthropic's Small Business plugin. Each item in it pairs an assumption with what happens if that assumption is wrong, expressed in dollars:

```
### Open assumptions

- <assumption> — <what happens if it's wrong, in dollars>
```

In the template's made-up example, one assumption is roof access by existing ladder, and the consequence is an added USD 1,800 if a crane is needed.